Only a short description of a tool failure reaches Claude when an agent runs on a Claude SDK's beta tool runner, the helper that automates the tool-use loop. Claude gets the message of the thrown exception, with Python adding the exception type, and never the complete stack trace. Passing failures along this way is the default: the runner intercepts the exception, wraps it as that call's tool result, and leaves the reaction to Claude. The field that identifies such a result as a failure is `is_error`, set to `true`.